**Four kinds of content that `auto` reads but does not count as intent**

The `auto` evaluation in Claude Managed Agents, where the server decides whether each tool call runs, can read tool results, fetched webpages, MCP server responses and messages between session threads. None of these counts as the developer's intent, and the server handles them as material to assess instead of instructions to follow. They are not ignored, however. Text inside any of them can influence the decision on a call, and the influence can even run toward allowing it.